You uploaded a file to Claude Platform yesterday, and today a listing from the Anthropic CLI (`ant`) leaves it out. The same symptom can hit an agent or a session. Usually the cause is a workspace mismatch: the login token making today's call is scoped to one workspace, while the resource was created under another, and the Claude API hides anything outside the token's workspace. The command that reveals which workspace is currently active is `ant auth status`.